Sooner or later an analyst may need more depth than the Claude Console offers at `platform.claude.com/spending/cost` (Cost) or `platform.claude.com/spending/api-usage` (Usage). Comparable historical data for the whole organization can be fetched by code, at a granular level, and analyzed further than those pages allow. The legacy interface that supplies it to Claude Console organizations is the Usage and Cost API, while new integrations should use the beta Usage and Cost Analytics API.